Adding computer use or browser use to a Claude API application that streams tool input unbuffered calls for the per-tool approach: set `eager_input_streaming` on the user-defined tools that need fine-grained tool streaming. The request-wide alternative fails here, because the API refuses any request containing both one of those toolset entries and the beta header. The header to remove is `fine-grained-tool-streaming-2025-05-14`.